A developer of a contract-summarizing tool logs the whole response of a Claude call charged to a client firm and combs through it for a field naming the payer. Nothing turns up.

No such field exists. With Linked billing, the Claude Platform OAuth beta that bills Claude API requests to a customer's own Claude organization, a billed request that succeeds returns a normal response with no statement of who paid. The bill is checked in the Claude Console.

Using a second organization as a test customer, the developer has someone with its Admin or Billing role open its Linked platforms page, where the app's spend this month shows within about a minute. On the developer's own User profiles page, a customer-billed request raises **Requests** and **Tokens** and leaves **Your spend** alone.